Moving a podcast show-notes generator from the direct Claude API to Amazon Bedrock looked like a one-line job. The PHP developer swapped the client for `MantleClient`, the Bedrock client in the Anthropic PHP SDK, and left `model: 'claude-opus-5-6'` as it was.

That model line has two problems. Model IDs on Bedrock take an `anthropic.` prefix, and Claude Opus 5.6 isn't on this client at all. Neither are Claude Sonnet 5.6, Claude Fable 5.2 and Claude Mythos 5.2, so adding the prefix to those names doesn't help. Claude Opus 5.5 with the prefix is a valid choice:

```php
use Anthropic\Bedrock\MantleClient;

$client = new MantleClient(awsRegion: 'us-east-1');

$message = $client->messages->create(
    model: 'anthropic.claude-opus-5-5',
    maxTokens: 16000,
    messages: [
        ['role' => 'user', 'content' => 'Write show notes for an episode on sourdough.'],
    ],
);
```